**Voice, Tone and Where Enforcement Goes Wrong in the Brand Voice Plugin**

Tribe AI's Brand Voice plugin for Claude Cowork includes a skill called brand-voice-enforcement. One of its reference files, "Voice Constant, Tone Flexes," rests on a single distinction. Voice is who the brand is: its personality, values and identity, which never change across channels or audiences. Tone is how the brand speaks in a given moment, and it moves along three dimensions: formality, energy and technical depth.

The file closes by naming four common enforcement mistakes: applying all voice attributes at maximum intensity, confusing voice with tone, rigid enforcement over natural flow, and ignoring the audience.

The first mistake concerns dosage. A brand's voice attributes are the traits in its "We Are / We Are Not" table, such as Confident or Direct in the file's illustrative example. The skill holds that not every attribute needs to shine in every sentence, and it advises letting 2-3 of them lead for the content type.

The second is a category error. When a user asks for "casual" content, the skill tells Claude to treat this as a tone request, lowering formality and raising energy. Voice is left alone, because the brand's personality stays the same.

The third concerns how strictly guidelines are read. In the file's words, "Guidelines are principles, not a checklist." Content should feel natural, and the skill counts it as a failure when a piece reads as mechanically assembled.

The fourth, ignoring the audience, completes the list.